**I run operations for a mid-sized company. I looked at "Building effective human-agent teams (beta)" on Claude Academy, but I figure it's all theory. Is there anything I can act on?**

It isn't only theory. Alongside its conceptual topics, this beta Claude Academy course includes a part called "Getting your organization ready". Two items there are aimed at preparation: "Organizational checklist" and "Some practical ways to get started". The first concerns readiness at the level of the organization, and the second turns to how to begin. "Some practical ways to get started" is the last lesson before the course quiz. For someone in an operations role who wants to prepare a company for teams of humans and agents, those two lessons are the most directly relevant ones.